Before a TRES Finance rollup rule is created, it helps to know exactly which sub-transactions it would affect and whether it matches nothing, overlaps, or has a configuration problem. That check is done in the TRES Finance plugin for Claude Code by `tres-rollup-review`, which calls `subTransactionRollupRulePreview` with all of the rule's filters applied. It serves as the pre-create quality gate for the `tres-rollup-rules` skill, and a user can also run it on its own against submitted rules or existing rules in the PENDING state.